An engineering director oversees a growing fleet of agents and must decide whether to write one feedback-processing agent for all of them or a separate one for each.

Warp calls this component the improver: an observer skill that runs on a schedule, reads accumulated human feedback, and proposes small edits to an agent's base skill. The Warp team's advice on the question is to meet in the middle. A templated base loop captures what the agents have in common, and domain-specific weights are layered on top of it. The count matters too: a handful of improvers can each own one loop, while a hundred should share. Warp founder Zach Lloyd notes that outside domain knowledge, "the improver skill for a code review agent is not that different from the improver skill for any other agent."